Base44 is a company that went from one engineer to hyper-growth, according to the description of its Code w/ Claude 2026 session, "From one person to 80: Scaling a hypergrowth engineering org with Claude Code". The description lists three steps along the way. Base44 was acquired by Wix, it absorbed a wave of new engineers, and it then found itself "shipping faster than any reasonable hiring plan could carry."